**I built the financial model with the initiating-coverage skill yesterday and I'm starting a fresh session today. Will the valuation task pick up the model by itself?**

It won't. Under the initiating-coverage skill, Anthropic's five-task equity research workflow in the financial-services repository, outputs are automatically available to subsequent tasks only within the same session. Across different sessions, you have to reference earlier outputs explicitly. The skill offers two sample requests, where `[path]` stands for the file's location:

```
"Use Task 3 with the model from yesterday at [path]"
"Use Task 5 with the research document at [path]"
```

The first fits your case: Task 3 is valuation analysis, and it needs the financial model from Task 2. The second hands the Task 1 research document to Task 5, report assembly.